**Single-session retrieval reflects the latest call**

`GET /v1/compliance/apps/sessions/local/{session_id}` and its `/messages` counterpart always reflect the exact latest retained Claude API call of a local session. These Compliance API endpoints serve Claude Enterprise sessions that run on users' machines. The list endpoint differs, because its `updated_at` can momentarily lag a session's last activity. Polling jobs cover that lag by overlapping their `updated_at.gte` windows, and a periodic reconciliation pass over an older window is a more thorough alternative to widening the overlap.